Finding funders, preparing proposals, and producing reports are the stages of fundraising that one Claude plugin supports for nonprofit teams. Marketing, hiring, and board support are also within its scope. The tool covering this range is the Claude for Nonprofits plugin, a collection of skills and connectors that was built with about 30 nonprofits.